**Our monorepo has a heavy build. How do I tell whether the suggested sizes for a self-hosted Claude Code runner are enough for us?**

Measure the build. In a Claude Code self-hosted environment (public beta on Team and Enterprise plans), builds and tests usually make up the biggest and least predictable share of a session's load. Run a representative build of your repository and record its peak CPU and peak memory.

Compare those peaks with the one-session starting values: 4 GiB of memory for both request and limit, a request of 2 CPUs and a limit of 4 CPUs. The Claude Code process needs room on top of the build's peak, so increase any value that leaves it none.